**Recovering from expired AWS credentials in Claude Code**

Suppose a request from Claude Code to Amazon Bedrock comes back with a credential error, or the local timestamp shows that the AWS credentials have passed their expiry. Claude Code can respond by running a refresh command of your choosing and then sending the request again with the new credentials. Expiry is the only trigger for this command, so it stays idle while the credentials are good. You enable the behavior by adding the command to your Claude Code settings file under the key `awsAuthRefresh`.